**Which Command? A Decision Guide for Matt Pocock's Skills**

The Matt Pocock's Skills plugin in the Claude marketplace offers slash commands for different engineering jobs. Find the situation that matches yours.

**Thinking and planning**

- If you have a decision and want it stress-tested, use `/grill-me`.
- If the work is large and will run across multiple sessions, use `/wayfinder` to plan it.
- If the project's terminology needs refining, use `/domain-modeling`.

**Turning talk into work items**

- When a conversation needs to become a formal spec, use `/to-spec`.
- When a plan needs to be broken into trackable tickets, use `/to-tickets`.

These two commands differ in both input and output. `/to-spec` starts from a conversation and yields a spec, whereas `/to-tickets` starts from a plan and yields tickets.

**Writing code**

- For test-driven development (TDD), use `/tdd`.
- For building from a spec, use `/implement`, which does the building with TDD.

Both commands involve TDD, and `/implement` is the one described as working from specs.

**Checking and improving code**

- To have code reviewed, use `/code-review`. It performs a dual-axis review, meaning that it checks two things: standards and spec compliance.
- To optimize the architecture of a codebase, use `/improve-codebase-architecture`.